**Is the Product Legal plugin for Claude just one launch review tool?**

No, launch review is one of eight listed components. The Product Legal plugin in the Claude marketplace includes seven skills: `cold-start-interview`, `customize`, `feature-risk-assessment`, `is-this-a-problem`, `launch-review`, `marketing-claims-review` and `matter-workspace`. It also includes `launch-watcher`, which runs daily and monitors the launch tracker. The first two skills deal with setting up and adjusting the plugin, `matter-workspace` manages workspaces for different clients or matters, and the other four do the reviewing: full launches, single features in depth, quick questions and marketing copy.